**What a client-side tool definition does**

A client-side tool definition is the description of a tool that an application passes to the Claude API. It performs no calculation or action. Its role is to let Claude signal that a tool should be used, with whatever arguments Claude specifies. In Anthropic's Python insurance chatbot on `claude-opus-5-6`, the `get_quote` definition computes nothing, and the premium comes from the application's own function, called with the arguments Claude supplied:

```python
premium = get_quote(**func_params)
```

Here `func_params` holds the `input` of Claude's `tool_use` block.